A flagged value on her latest blood panel has Hannah, a wedding photographer, tempted to skip her follow-up appointment and ask Claude whether to change her medication.

Claude with the HealthEx connector, which links a person's own health records for Claude Pro, Max, and Ultra users in the United States, isn't meant for that decision. It is designed to help people better understand and take ownership of their healthcare, not to provide medical advice, diagnoses, or treatment recommendations. Medical decisions always call for consulting a physician.

The connector does fit the preparation. Hannah can ask "Help me understand my most recent lab results" and then "What questions should I ask my doctor at my next visit?" She keeps the appointment and brings the medication question to her physician.